When someone doing go-to-market (GTM) work needs customer quotes, references, examples, proof, win evidence, product feedback or material for a case study, the Endgame plugin for Claude has a skill intended for that request. It locates source-backed evidence from customers, evaluates what it has found and packages the result. The plugin lists this skill under the name customer-evidence.